Prompt cache diagnostics on the Claude API expect a `Diagnostics` value with every turn, turn one included. A Go developer might fill the first request with `anthropic.DiagnosticsParam{}`, but the Claude Go SDK sends nothing for an empty struct. What the first turn needs is an explicit null for the previous message ID. The function for that is `param.Null[string]()`, imported from `github.com/anthropics/anthropic-sdk-go/v2/packages/param`.

```go
// Sends nothing:
Diagnostics: anthropic.DiagnosticsParam{},

// Correct on the first turn:
Diagnostics: anthropic.DiagnosticsParam{PreviousMessageID: param.Null[string]()},
```